The S3 bucket and KMS key for an eligible end customer can be held by either party under Enterprise Frontier Safeguards (EFS) on Amazon Bedrock, and the platform decides this for each customer. The holder also reviews Safety Cases. When the platform holds both, data is stored in the platform's bucket and the platform reviews. When the end customer holds both, data is stored in their bucket and the end customer reviews.